**I switched to mid-conversation system messages because they're supposed to be cache-friendly, but nothing is being cached. What did I miss?**

Check whether your request includes `cache_control`. A mid-conversation system message, a `{"role": "system"}` entry appended to `messages` in the Claude Messages API, leaves an existing cached prefix intact, but it does not switch prompt caching on or write a cache entry by itself.

You enable caching in one of two ways: the top-level automatic caching field, or an explicit breakpoint on a content block, such as `"cache_control": { "type": "ephemeral" }`. With neither in the request, nothing is cached, so the system message has no savings to protect.